A veterinary clinic's assistant displays whatever arrives in `text` blocks. Staff report that it sometimes starts a lab-system lookup without a word, although it should explain what it's doing.

On the Claude Messages API, Claude's text doesn't always come back as a `text` block. On some models, text that Claude writes before a tool call can be returned as a `thinking` block, and at those models' default `thinking.display` the block is empty. This includes text before `wait`, the tool that Claude calls with async tools when it has nothing else to do or say until a slow call's result arrives.

The developer should look up the affected models and settings under "Progress updates between tool calls" in Anthropic's Thinking documentation. If staff have to see such text, giving Claude a tool that sends the user a message makes delivery more likely.